A founder who has been itching to write software asks when she is finally allowed to start, and how much to make. In Anthropic's Founder's Playbook, Claude Code, the agentic coding environment, enters the Idea stage once she has a validated hypothesis and a stress-tested solution concept. Even if she has been tinkering all along, that is the point to generate her official lightweight prototype. The guide defines it as "the minimum surface area needed to put your idea in front of a real human and get a genuine reaction." She is not yet building a real-world product. What Claude Code helps her construct is a functional sample of the idea, meant for use in customer and investor conversations.